**Q: I'm new to all this. Before Claude can use Mem0 for memory, do I have to download something and run it on my laptop?**

You don't. The Mem0 integration for Claude is cloud-hosted, and its Claude marketplace listing says so in four words and a comma: "Cloud-hosted, no local install." That means the memory service runs in the cloud and you have nothing to install on your own machine. The listing, at claude.com/marketplace/plugins/mem0, offers an "Add to Claude" link. After Mem0 is connected, Claude gains persistent memory across sessions and can store, search, update or forget memories as new information arrives.